**Q: What order do messages go in when C# code answers Claude's tool call itself and appends an instruction?**

Assistant turn first, tool result second, follow-up last. In the C# SDK's tool runner (beta), with `message` from the loop and `toolUseBlock` picked from its content on a `tool_use` turn:

```csharp
var toolResult = new BetaToolResultBlockParam(toolUseBlock.ID)
{
    Content = await getWeatherTool.ExecuteAsync(toolUseBlock, default),
};

runner.PushMessages(
    new BetaAssistantMessageParam
    {
        Content = new BetaMessageContentParam(
            JsonSerializer.SerializeToElement(
                message.Content.Select(block => block.Json).ToArray()
            )
        ),
    },
    new BetaUserMessageParam { Content = new List<BetaContentBlockParam> { toolResult } },
    new BetaUserMessageParam { Content = "Answer in one sentence." }
);
```

The result block is constructed with the tool use block's `ID` and travels in a user message. The assistant message must be included because `PushMessages()` flags state as modified, so the runner neither appends that turn nor runs its tool calls.